A build engineer named Tomás charts how often Claude Code clears out old transcripts. His dashboard has gaps: quick two-minute sessions show nothing, and neither do some scripted runs.

Those gaps follow from how Claude Code schedules its retention cleanup sweep, the background job that removes data older than `cleanupPeriodDays` and logs the `claude_code.retention_sweep` OpenTelemetry event (v2.1.227 or later). The sweep runs no more than once per session. When any session on the same machine already swept within the last 24 hours, Claude Code holds the new sweep back by at least 10 minutes, and a session that ends before then sends no event. Running `claude -p` with `--bare` skips the sweep entirely, so those runs emit nothing either.

A gap doesn't come from an empty sweep, though. A run that finds nothing to delete still emits `claude_code.retention_sweep`.